**Q: Why did Claude Cowork stick for Travis Bryant?**

The Anthropic sales leader, who runs US mid-market go-to-market, credits the interface, and he names three things about it. First, prompts read like English sentences. Second, outputs land in formats he already works in: docs, web pages and Salesforce updates. Third, the human-in-the-loop pattern is built in, meaning that Claude proposes and he approves before anything ships. Bryant adds that sales is full of people who took the job for the customer conversations, and that Claude Cowork can give them back the hours for those.